**Writing a change ticket to move an existing self-hosted Claude Managed Agents deployment onto `runc`. What's the rollout command, and what risk should the ticket flag?**

Once the sandbox nodes are reserved, the `runc` RuntimeClass exists and `cma-values.yaml` names it, upgrade the sandbox chart:

```bash
helm upgrade cma kubernetes/chart --namespace cma -f cma-values.yaml --wait
```

The working directory must be the top directory of the archive for your server's release. Flag the timing if the cluster is on Amazon EKS: this step removes the `gvisor` class, so schedule it after you are finished with the sessions that use that class. Flag the security change as well. Under `runc`, the standard container runtime, agents' commands share the node's kernel, and a kernel flaw can give an agent control of the node and every pod on it.